**Pre-release checklist: a rules assistant on Claude Sonnet 5.6 or Opus 5.6 (Anthropic PHP SDK)**

The assistant answers questions about a long board-game rulebook over several turns, shows its reasoning, and caches the rulebook. This request, shown for Claude Opus 5.6, is the one under test:

```php
$message = $client->messages->create(
    model: 'claude-opus-5-6',
    maxTokens: 16000,
    thinking: ['type' => 'adaptive', 'display' => 'summarized'],
    system: [
        ['type' => 'text', 'text' => $rulebook, 'cacheControl' => ['type' => 'ephemeral', 'ttl' => '1h']],
    ],
    messages: [['role' => 'user', 'content' => 'Can I trade during another player\'s turn?']],
);
```

1. **No attempt to turn thinking off.** Claude Opus 5.6, Sonnet 5.6 and Opus 5.5 always think. `['type' => 'disabled']` fails with a 400 whatever the effort, and a thinking budget fails the same way. Omitting `thinking:` and sending `['type' => 'adaptive']` are equivalent.
2. **Display requested.** The reasoning panel needs `'display' => 'summarized'`. Without it, Fable 5/5.1/5.2, Mythos 5/5.1/5.2, Opus 4.7+ and Sonnet 5+ return empty thinking text, since display defaults to omitted.
3. **Signatures untouched.** Wherever thinking blocks are sent back on later turns, the opaque `$block->signature` string is preserved verbatim.
4. **Marker on the last system block.** `system:` is an array of text blocks with camelCase keys, and the final block holds `cacheControl`. The `'ttl' => '1h'` entry gives the cache a one-hour time to live.
5. **Cache activity observed.** Test runs log `$message->usage->cacheCreationInputTokens` and `$message->usage->cacheReadInputTokens`, the values that verify cache hits.